**Q: What is Claude Cowork, and do I have to sit there supervising it?**

Claude Cowork is a desktop application in which Claude works across local files and connected apps to complete multi-step matters. According to Anthropic's guide for the legal industry, it can run for minutes or hours on a single task, and the lawyer reviews the output once the task is done.

During a run, Cowork can read and write local documents, call connected services like iManage, NetDocuments, Box and Microsoft 365, and coordinate work across files and apps. One of the guide's example tasks shows the scale of request it takes: "Review the data room contracts in Box, flag material issues, and produce a diligence summary."